Nearly everything that a spreadsheet-automation agent produces is a tool call. Its developer assumes that a refusal in the middle of such a call ends the job, so he has written a wrapper that restarts the whole task by hand.

On the Claude API, a request can use server-side fallback, in which a fallback model steps in after a refusal. When that request also enables Resumable Messages (beta, header `resumption-2026-10-08`), a refusal inside a tool call can fall back.

The agent then has some cleanup to do. The refusing model's incomplete block does not stay in `content`, while its complete blocks do. The API skips each tool call with no result that comes before a `fallback` block in the same `assistant` message, and the agent must not run a skipped call. A request that is resuming a paused turn does not fall back.